**Q: I want a Claude Code helper that can query my database for reports but can't change anything. Is there a known pattern?**

Yes. Claude Code's example database query validator is a subagent named `db-reader`. A subagent is a specialized assistant that runs in its own context window with its own system prompt and tool access. `db-reader` has Bash access, so it can run queries, and it adds a hook, a script that Claude Code runs before each Bash call. That hook blocks commands containing common SQL write keywords such as INSERT, UPDATE, DELETE and DROP.

The hook alone doesn't deliver "can't change anything." It lets other writes through, meaning any write that avoids the listed keywords. Connect the subagent with a read-only database user so that those writes are covered too.